**How Hebbia evaluates a new Claude model, step by step**

Hebbia makes research and diligence software for finance. Its applied AI research team, headed by Adithya Ramanathan, follows the routine below, as described in July 2026, with Claude Fable 5 as the example.

1. **Use a hard, domain-specific benchmark.** Hebbia's benchmark is specific to finance and is built to be difficult on purpose.
2. **Compare against the incumbent.** Each new model runs head to head against the model it would replace.
3. **Mirror real work.** Researcher Joe Renner runs a battery of tests that replicate key use cases of finance knowledge workers.
4. **Test document question answering.** One test covers question answering and citation finding over financial documents.
5. **Test the agent.** Another sends open-ended, multi-source analysis through Hebbia's agent system, with the tools that its chat product uses.
6. **Read the measures.** On the question-answering and citation test, Claude Fable 5 posted about a 20% relative gain in accuracy, better than Renner had seen from any other new model, while citation match held roughly steady. Renner believes the improvement comes from the model better understanding the evidence it finds.
7. **Expand the benchmark.** With each release the team adds to what the benchmark measures, so that it keeps pace with improving models.

Divya Mehta, Hebbia's founding product manager, explained Claude Fable 5's gains this way: "It comes down to two seemingly fundamental qualities: the ability to find the right information from a dense data set, and then synthesize it correctly." She added that such capabilities seem fundamental but "have massive impact when we think about finance and research workflows."